While writing the on-call runbook for a screenplay-drafting service, an engineer wants one entry per way a long stream can end early. The team has turned on a beta option for picking responses back up, and the generic "save and continue" entry may no longer cover everything.

That option is Resumable Messages, a beta feature of the Claude Messages API. For requests that enable it, two situations get dedicated steps:

| Situation | Action |
| --- | --- |
| The stream hits `max_tokens` or the server timeout | It ends with a stop reason. If the `message_delta` event includes a resumption token, resume the stream. |
| The stream fails on a request that sent a resumption token | Send that request again with the same token. |

The runbook should also note that the server timeout sometimes ends in a `timeout_error` instead. Both rows apply only when the request has Resumable Messages enabled.